Claude Opus 5.6, Claude Sonnet 5.6 and Claude Opus 5.5 accept a single thinking setting on the Claude API: adaptive. A request that tries `disabled` gets a 400, and so does one that sets `budget_tokens`. Thinking on these three models therefore has no off switch and no token budget. Valid requests either send the adaptive setting shown below in TypeScript or omit `thinking`, which gives adaptive as well.

```typescript
thinking: { type: "adaptive" },
```